Data residency and data retention cover separate questions about a Claude Console organization's data. Data residency sets two locations: where inference runs and where data is stored. Data retention is about time, namely how long Anthropic keeps data, and zero data retention falls under it. A Claude Console organization is the kind used for building with the Claude API.